On her first day with a new Mac, Priya, a freelance web developer, finishes a fix for a client and tries to send it for review in one step. The pull request never gets created.

She ran `/commit-push-pr` from the Commit Commands Plugin for Claude Code. That command commits, pushes and then opens the pull request with `gh pr create`, which belongs to the GitHub CLI (`gh`). When `gh pr create` fails, the plugin's README lists three fixes.

The first is to install the GitHub CLI. On macOS this is done with Homebrew, and the README also points to the installation information at cli.github.com. The second is to authenticate.

```bash
brew install gh
gh auth login
```

The third fix is to ensure that the repository has a GitHub remote. The command's requirements add that the remote must be named `origin`.